**Green on the test server. Are directory users seeing the option yet?**

*Every step of our sign-up-from-connector check passed with a custom connector. Someone adding us from the Connectors Directory now gets Continue with Claude, right?*

Not yet. A passing run on your test server shows that your authorization server handles `idp_hint=claude`, the parameter that asks you to sign the person in with Claude. It doesn't enable anything on your listing.

The dialog box that offers **Continue with Claude** stays off for your listing until two things happen: you test sign-up with your listing, and you ask Anthropic to turn the dialog box on. Signing in with Claude is a Beta Service, so endpoints, parameters, and behavior can change during the beta.